**Q: I had months of conversations with Haiku 4.5, including recipes and trip plans. Did they get wiped when the model went away?**

Nothing was deleted. Your Claude Haiku 4.5 chats are still in your account, even though Anthropic removed Haiku 4.5 from the model selector on October 29, 2026 for the Free, Pro, and Max plans in chat, Claude Cowork, and Claude Design.

One thing does differ when you go back to them. If you continue one of those chats after October 29, 2026, Claude responds using Claude Haiku 5.5, the replacement model, and you can switch to a different model whenever you like. To keep a copy of the conversations, you can export your Claude data at any time.